**Q: The Claude Cookbook has a lot of Managed Agents recipes. Which one should I do first if I've never touched the API?**

Begin with "Managed Agents tutorial: iterate on a failing test suite," which is the Cookbook's entry-point tutorial for the Claude Managed Agents API. Paul Yang wrote it, and it dates from April 2026.

The exercise is to get an agent to fix three planted bugs in a `calc.py` package. Along the way, the tutorial walks through creating an agent, an environment, and a session. It also covers file mounts and the streaming event loop. You can find it at platform.claude.com/cookbook under Claude Managed Agents and Tools.